A team building a spreadsheet-reconciliation tool for accountants swapped the model for a single run. They had set an effort level on their stored agent, and they are puzzled that the run did not use it.

This is how model overrides work in Claude Managed Agents (beta). A session, meaning one run of a stored agent, can replace the model through the `agent_with_overrides` form of its `agent` field. When it does, the agent's own `effort` setting is not carried over. A `model` override that has no `effort` runs at that model's default effort level.

The fix is to state the effort again inside the override. On an agent, `model` can be a bare string such as `"claude-opus-5-6"` or an object shaped `{id, speed?, effort?, inference_geo?}`. The team puts the `effort` value they want inside the `model` override of the CreateSession request, and that value is applied to the session.